**Q: We'd like Claude active in our operations channel but mostly quiet in the general one. Is its behavior one setting for the whole workspace?**

It isn't one workspace-wide choice. With Claude Tag, which adds Claude to channels in a team workspace like Slack, these decisions are made for each individual channel you add it to. In every channel, your organization can decide three things: what Claude works on, how often it chimes in, and how much it can do on its own. Claude can therefore speak up often in your operations channel and rarely in the general one. Claude Tag is available for Team and Enterprise accounts.